`tool_use` / `tool_result` pairs let a running Claude conversation receive new versions of an editable file while the opening message and `system` stay exactly as last sent. Thinking produced since those two last changed is kept. If they changed earlier in the conversation, also send `"drop_block"`, which needs `adaptive` thinking:

```json
"block_binding": {"prefix_mismatch_behavior": "drop_block"}
```

That object goes under `thinking`. The drawback is that the old text remains where Claude reads it as an instruction. A secret, injected text or personal data that must be deleted cannot be left there and has to be removed.